A chat-ops bot at a moving company reads failures from a Claude export job and suggests a remedy. For one message it always posts "just switch the credential back on", and today that advice leads nowhere.

The message came from the Claude Platform Compliance API as a 401 `authentication_error`:

```text
API key has been deactivated.
```

This text covers two states, a disabled key and a deleted key, and it reads the same for both. A disabled key can be re-enabled, after which the request can be resent. A deleted key cannot be restored, so the fix is to create a new key and update the integration. Since the wording can't reveal which state applies, the developer rewrites the bot's reply: find out whether the Compliance Access Key or Console Admin API key was disabled or deleted, re-enable it in the first case, and replace it in the second.